Running Claude Code on pay-as-you-go API keys from a Commercial organization means that any zero data retention (ZDR) coverage comes from the Claude API's Legacy ZDR arrangement, and the Enterprise guide to ZDR does not explain that arrangement. The guide serves Claude Enterprise organizations alone, telling them how to ask for enablement and which features are disabled under their separate offering. It is the Claude Code ZDR documentation, published at `https://code.claude.com/docs/en/zero-data-retention`.